Before a holiday sale, Ingrid has to tell her online shop's owners how many calls per minute their Anthropic organization is allowed. She manages the setup in Terraform and wants the actual number.

It appears in `items.limits` of the `anthropic_rate_limits` data source, which belongs to the Anthropic Terraform provider (public beta). Each element has two read-only attributes. `type` is a string naming the limiter type, for example `requests_per_minute` or `input_tokens_per_minute_cache_aware`. `value` is a number holding the configured limit for that limiter type. An entry's `limits` is a list, so Ingrid selects the element she wants by its `type`:

```hcl
data "anthropic_rate_limits" "models" {
  group_type = "model_group"
}

output "requests_per_minute" {
  value = {
    for item in data.anthropic_rate_limits.models.items : item.id => [
      for l in item.limits : l.value if l.type == "requests_per_minute"
    ]
  }
}
```